**Q: Apart from querying data and managing things, does the Supermetrics plugin for Claude have lookup, helper or support tools?**

It does. The tool list for Supermetrics Marketing Analytics in the Claude marketplace includes several with "get" or "read" in their names: `campaign_and_resource_get`, `get_dashboards`, `get_business_context`, `read_audits_and_monitors`, `get_user_and_team` and `get_today`. It also lists `creative_picker`, `marketing_utilities` and `supermetrics_guide`. Two more have names that point to support, `get_support_tickets` and `contact_supermetrics`. These eleven appear alongside the plugin's other tools, such as `data_query` and `manage_campaign`.